**`anthropic-version` header in Claude Code**

`anthropic-version` is the request header in which Claude Code states the API version, currently `2023-06-01`.

```
anthropic-version: 2023-06-01
```

It has a similarly named counterpart. Requests in the Amazon Bedrock format and in the format of Google Cloud's Agent Platform (formerly Vertex AI) also include an `anthropic_version` field in the request body. That field holds the provider dialect string, so a gateway shouldn't expect it to match the value in the header.